A freelancer writing a wedding seating planner wants Claude to suggest table arrangements from a guest list. She is unsure whether a cloud provider must sit in the middle, or whether going straight to Anthropic is the only route.

Either works. The Messages API, which gives direct prompting access to Claude, can be reached through the Claude API itself or through six other platforms:

- Amazon Bedrock
- Amazon Bedrock (bedrock-runtime)
- Claude Platform on AWS
- Claude Models on Google Cloud (Anthropic managed)
- Claude Models on Google Cloud (Google managed)
- Microsoft Foundry

All models are Available on each. Taking the direct route, her request in the Python SDK is:

```python
import anthropic

message = anthropic.Anthropic().messages.create(
    model="claude-opus-5-6",
    max_tokens=1024,
    messages=[{"role": "user", "content": "Seat these 40 guests at five tables: ..."}],
)
print(message)
```

This code targets the Claude API.